Nora heads a small grants office and hasn't decided whether her staff will need Claude Code. She hesitates during setup, worried that whatever she picks now will be locked in.

The choice isn't permanent. In the Claude for Government organization setup wizard, the **Products** step is marked **Optional** in the step list, and the product switches can be changed later from the Config page. As the organization owner, Nora can turn on Claude Desktop now, leave Claude Code off, and move on to the Finish step. If her office wants Claude Code in a few months, she turns its switch on from the Config page. Turning a product on allows members to sign in to that application, unless the tenant administrator has turned it off for the whole tenant.